**Q: We tidy conversation history before resending, which includes stripping messages with empty content. Any risk for the system message that changes effort?**

Yes, exempt it from the cleanup. The empty `system` message is how per-message effort works (a beta Claude API feature on select models, header `mid-conversation-output-config-2026-07-01`), and it should stay in place on later requests.

On models with preserved thinking, removing that message invalidates the thinking blocks that come after it. Moving it to another position has the same effect, and so does inserting one earlier in the conversation than content you already sent. What the API then does with the invalidated blocks depends on the `prefix_mismatch_behavior` setting. A history filter should treat any `system` message carrying `output_config.effort` as fixed.